**Worked example: why counting the r's in "strawberry" was hard for LLMs**

There was a time when most large language models (LLMs) could not say how many r's are in "strawberry." Following the question through a model shows why, and it shows how text travels to and from models such as Claude.

**Step 1: what the person sees.** The word is a row of individual letters, and counting means looking at each one.

**Step 2: what is sent.** The question is split into tokens. Each token is a chunk of text paired with a numerical ID from a vocabulary the model learned. The model gets neither the raw string nor a character-by-character code in the style of 'H' = 72, 'i' = 105.

**Step 3: what the model works with.** It receives one number per chunk, so the individual r's are not laid out as separate items to be tallied.

**Step 4: what the model knows about those numbers.** Training taught it the meanings of IDs. To borrow another word as an illustration, a model has learned what token 4062 means, not what "quick" means. The vocabulary is fixed into the model and cannot be swapped after training, a condition known as being "locked to a tokenizer."

**Step 5: what comes back.** The answer is produced in the same form as the input, as a list of token IDs. Those IDs are decoded into the text that the person reads.

The person asked about letters, while the model handled chunk IDs on the way in and on the way out.